**I figured the Claude button's CSS was self-contained. Can my site's styles really leak into it?**

They can. The Claude button for Claude Platform OAuth (a Beta Service that may change and might not suit production use) is an element on your page, and a rule in your own style sheet, such as one for `.nav a`, can override its styles. The button then no longer matches the required colors and sizes.

Fix this in your own rule by making it skip elements that have the `claude-button` class:

```css
.nav a:not(.claude-button) {
  /* your navigation link styles */
}
```

Apply the same treatment to any other rule of yours that reaches the button, whether it's the sign-in button or the Linked billing one.